An IT administrator rolled out a research app to forty Windows workstations and wanted every machine on the version he had tested. Researchers kept seeing a prompt for a newer release and installing it on their own schedule.

The app was the Claude Science desktop app. On Windows it checks for updates in the background, shows **Update available** when one is ready, and installs it when the user chooses **Restart to update**. Administrators who distribute the app themselves can turn the background check off in the app's configuration file, `config.toml`, with one line under `[update]`:

```toml
[update]
auto_update = false
```

This setting belongs to the standalone desktop app, which has closed and is no longer offered for download. Access ended on December 16, 2026 (January 8, 2027 for Enterprise), and Claude Science is now in Claude.